`kms:DescribeKey`, `kms:Encrypt`, and `kms:Decrypt` are the AWS KMS permissions that a principal must hold on a key before attaching it to a workspace on Claude Platform on AWS. They are needed in addition to the platform's own IAM action. Attaching a registered customer-managed encryption key (CMEK) counts as a workspace operation, which makes `CreateWorkspace` or `UpdateWorkspace` in the `aws-external-anthropic` namespace the action that authorizes it.